**Fetching only restricted and banned profiles**

A support lead at a language-learning company wants a list of the user profiles that are restricted or banned. Her engineer, Tomás, currently downloads every profile from the Claude API and throws most of them away in a script.

He can let the server filter. The beta List User Profiles endpoint, `GET /v1/user_profiles`, takes an optional `enforcement_status[]` query parameter. It returns only profiles whose `enforcement_status` is one of the values given: `unrestricted`, `pending`, `restricted` or `banned`. Repeating the parameter matches any of several statuses.

```bash
curl -G https://api.anthropic.com/v1/user_profiles \
    -d 'enforcement_status[]=restricted' \
    -d 'enforcement_status[]=banned' \
    -H 'anthropic-version: 2026-10-21' \
    -H "Authorization: Bearer $ANTHROPIC_API_KEY"
```

Filtered pages can be short or empty while more results remain, so Tomás continues until `next_page` is null. The filter is rejected under the `user-profiles-2026-09-04` and earlier beta headers.